Losing the partial answer does not mean losing the credit. An application that tried to continue a refused Claude response on another model and got a 400 error back can remove the partial assistant turn and send the conversation exactly as it was first sent. The token from the refusal goes along again, so this simpler request can still be billed at cache read prices, which differ by model. In the fallback credit beta (header `fallback-credit-2026-07-01`), that is the second retry: original messages plus the unchanged `fallback_credit_token`.